The GovTribe plugin for Claude, which provides government contracting workflows through the GovTribe MCP (Model Context Protocol) server, includes five skills. They are `govtribe-capture-workflows`, `govtribe-deep-dive`, `govtribe-market-intelligence`, `govtribe-pricing-data` and `govtribe-proposal-workflows`. All five names begin with the prefix `govtribe-`, and the plugin's page in the Claude marketplace on claude.com lists them under the heading "What's included."